Attribution of Claude API requests to end customers should be handled at a single shared point, such as the wrapper around your API client or your gateway. That code fetches the `uprof_` user profile ID from your record of whoever is signed in and hands it to the Anthropic Python SDK, which turns it into the `anthropic-user-profile-id` header. The argument that receives it is `user_profile_id`:

```python
import anthropic

client = anthropic.Anthropic()

def ask_for_customer(profile_id, text):
    return client.messages.create(
        model="claude-opus-5-6",
        max_tokens=1024,
        messages=[{"role": "user", "content": text}],
        user_profile_id=profile_id,
    )
```